The phase 2 `PROMPT.MD` of "How We Claude Code," a workshop sample in Anthropic's cwc-workshops repository, opens with this instruction:

```
Read ../phase-1-planning for its spec file, then help me figure out the overall design of this app.
```

The AI is therefore told to take in the phase 1 spec first and only afterward help the user settle the app's overall design. The path in the prompt, `../phase-1-planning`, differs from the folder name in the workshop README, which lists phase 1 as `phase-1-exploration`.